"Which folder do I point the agent at?" asks a developer building a grading tool for a wine importer. Tasting scores go in, and a ranked report has to come out.

A Claude Managed Agents (beta) sandbox uses a different directory for each direction. Files that the developer mounts land under `/mnt/session/uploads/`, and they are read-only copies. Files that the agent writes to `/mnt/session/outputs/` are exposed through the Files API, scoped to the session. With the Python SDK on the Claude API, the scores are mounted like this:

```python
session = client.beta.sessions.create(
    agent=agent.id,
    environment_id=environment.id,
    resources=[
        {"type": "file", "file_id": file.id, "mount_path": "/scores.csv"},
    ],
)
```

The agent is then told to read `/mnt/session/uploads/scores.csv` and save its report as `/mnt/session/outputs/ranking.md`. On Amazon Bedrock, sessions get files without the Files API.